**Q: I remember `claude plugin validate` not catching mistakes in a plugin's `.mcp.json`. Is loading the plugin still the only way to find a bad server entry?**

Not on Claude Code v2.1.281 or later. From that version, `claude plugin validate` checks the plugin's `.mcp.json`, the file at the plugin root that declares its MCP servers. Any server entry that Claude Code would drop when loading the plugin is reported as an error.

Run it in your shell from the plugin directory:

```bash
claude plugin validate .
```

The check requires v2.1.281 or newer, so on an older version you shouldn't count on the validator to flag these entries.